Before a webhook handler starts a self-hosted worker for Claude Managed Agents (beta), it verifies the payload it received, and afterward it claims work from the right environment. Three exported values on the handler host cover these jobs. The environment is identified by `ANTHROPIC_ENVIRONMENT_ID`. The Python client logs in by passing the value of `ANTHROPIC_ENVIRONMENT_KEY` as its `auth_token`:

```python
import os
import anthropic

client = anthropic.AsyncAnthropic(
    auth_token=os.environ["ANTHROPIC_ENVIRONMENT_KEY"],
)
```

Payload verification relies on the third value, a signing key of the form `whsec_...`, which is exported as `ANTHROPIC_WEBHOOK_SIGNING_KEY`.